A query reaching back to early November 2026 may return `trusted_device_revoked` or `account_deleted` for someone whose email domain the parent organization never verified. That result is expected in the Compliance API Activity Feed. Recording for members outside verified domains was possible up to roughly 17:00 UTC on November 13, 2026, and those account-level activities were kept rather than removed.